**`assistant` messages in Claude API `2026-10-21`: what replayed content can hold**

An `assistant` message carries Claude's side of a conversation, including earlier replies sent back in a later request. Under Claude API version `2026-10-21`, its `text` blocks may keep their `citations`. A document nested in another block, like a web fetch tool result that Claude returned, is accepted as well. A `document` block placed directly in the `assistant` message is the exception: it produces a 400 error and belongs in a `user` message.